# Planning Checklist for MCP Tools

This checklist follows Anthropic's mcp-builder skill, a guide for building MCP (Model Context Protocol) servers whose tools let LLM agents work with an external service. It applies before implementation begins.

**The service's API**
- [ ] The API documentation has been reviewed.
- [ ] Key endpoints, authentication requirements and data models are identified.
- [ ] A list of endpoints to implement exists, beginning with the most common operations.
- [ ] The list prioritizes comprehensive API coverage.

**Tool names**
- [ ] Each name is clear, descriptive and action-oriented.
- [ ] Prefixes are consistent across the server.

The skill's two sample names, `github_list_repos` and `github_create_issue`, share the prefix `github_` and follow it with an action. It says names like these help agents find the right tools quickly.

**Context management**
- [ ] Tool descriptions are concise.
- [ ] Each tool returns focused, relevant data.
- [ ] Agents can filter and paginate results.

According to the skill, some clients support code execution, and that can help agents filter and process data efficiently. It says this of some clients, not all of them.

**Error messages**
- [ ] Every message guides the agent toward a solution.
- [ ] Messages include specific suggestions and next steps.

The skill's term for such messages is "actionable." A message that only reports a failure does not meet that standard.